**Worked example: a game shop built with the Xsolla AI Toolkit**

Suppose a studio wants a web shop for its game and has added the Xsolla AI Toolkit plugin from the Claude marketplace. Four requests come up, and each matches one skill as the plugin's listing describes it.

*"Build us a shop from start to finish."* This is a case for shop-setup, whose description marks it as the starting place for any end-to-end shop request. It orchestrates the building of a complete Xsolla Headless Shop, meaning a storefront assembled by AI from Login, the Store API and the Headless Checkout SDK.

*"We sell items, an in-game currency and bundles, with prices that vary by region."* All of these are in the scope of catalog-design, which sets up the game's Xsolla catalog and wires the full sell-side flow. Besides virtual items, virtual currency with its packages, bundles and regional pricing, it handles game key packages and item groups.

*"The payment screen should be ours to design."* Here headless-checkout-integration applies. It brings in Xsolla Headless Checkout, a payment UI that the listing calls fully customizable and client-controlled. The UI rests on the `@xsolla/pay-station-sdk` JavaScript SDK, and card data remains isolated inside secure iframes.

*"It works in sandbox, and we want real payments."* The production skill moves a headless shop from sandbox to live production payments. Its coverage includes the licensing agreement, the tax interview, flipping the sandbox flags and token mode, and deploying a public HTTPS storefront along with webhooks.